**Decision guide: which field holds which customer data on a Claude API user profile**

When a platform registers an end customer with `POST /v1/user_profiles`, several optional body parameters can hold information about that customer. Pick by the kind of data.

**The customer's real-world name goes in `name`.** It suits a person or a company, takes up to 255 characters, and no profile is required to have one. For a `passthrough` profile, which represents a company the platform resells Claude access to, send that company's name where it is known.

**Your internal key goes in `external_user_details.reference_id`.** A typical value is the key of the end-user's row in your database, from 1 to 255 characters long. Anthropic does not interpret the string and does not enforce uniqueness, so two profiles can carry the same reference.

**Standard descriptive facts go in the other `external_user_details` fields.** The object records details as the platform states them. Besides `reference_id`, it offers `account_status`, `country`, `email_hash`, `entity_type`, `name_hash` and `onboarded_at`. You may send any subset, because each field is optional.

**Anything without a dedicated field goes in `metadata`.** This free-form map has room for 16 keys. A key may be up to 64 characters and a value up to 512, and each value has to be a non-empty string.

**Check your beta header before choosing.** Under the legacy `user-profiles-2026-03-24` and `user-profiles-2026-08-18` beta headers, `external_user_details` is not accepted. Your reference travels in the top-level `external_id` there, and `user-profiles-2026-08-18` additionally takes `external_user_onboarded_at`.